**Q: People mention "SDK spans" and "API spans" for Claude's OpenTelemetry tracing. What's the difference, and where do I set up a destination?**

SDK spans are emitted inside your application by the SDKs. They are in beta on all five platforms: the Claude API, Claude Platform on AWS, Amazon Bedrock, Google Cloud Vertex AI and Microsoft Foundry.

API spans are the ones sent to destinations, and they cover the Messages API and Managed Agents. They are in beta on the Claude API and Claude Platform on AWS only, so Bedrock, Vertex AI and Foundry users have SDK spans alone.

Add a destination through the Admin API or the Console. On Claude Platform on AWS, go through Amazon's gateway with SigV4 and IAM, or use the Console.